OpenTelemetry tracing sends the turns, model requests, and tool uses of a Claude Managed Agents (beta) session to your own observability platform. It is one of three observation options. The session viewer in the Claude Console, open only to Developers and Admins, lets you inspect what the agent did without writing code. The session's `usage` totals (`Usage` in C# and Go) tell you what that work consumed.